**Q: Claude started a dev server and a couple of subagents in my VS Code session. Where do I see what's running, and how do I kill one?**

Type this in the prompt box of the Claude Code VS Code extension:

```text
/tasks
```

That command opens the agent map, a list of the session's subagents and background tasks. A dev server is one example of a background task that appears there.

Each entry is a row. Click the row for the subagent or task you care about and its card opens. From the card you can read its activity or stop it, so inspecting and shutting down the dev server happen in the same place.